A code-review bot runs on Claude Opus 5, and its maintainer has been asked to justify an upgrade in a short note. He needs to know what improves, what behaves differently, and what stays put.

Claude Opus 5 is a legacy model, and Claude Opus 5.6 is the current Opus:

| | Claude Opus 5 | Claude Opus 5.6 |
| --- | --- | --- |
| Input / output per million tokens | $5 / $25 | $4 / $20 |
| Reliable knowledge cutoff | May 2026 | Oct 2026 |
| Default effort (Claude API) | `high` | `medium` |
| Thinking | Adaptive | Adaptive (always on) |
| Context window | 1M | 1M |
| Max output (synchronous Messages API) | 128K | 128K |

The newer model is cheaper and has a later cutoff, with the same size limits. Adaptive thinking means the model decides how much to think, steered by the effort parameter. If the bot never sets effort, switching to Claude Opus 5.6 moves it from `high` to `medium`.